The routing guardrail of `build-zoom-phone-integration`, the Zoom Phone skill in the partner-built Zoom plugin from Anthropic's knowledge-work-plugins repository, matches a user's need to an integration method. If the user needs embedded softphone behavior in a web app, the guardrail says to use Smart Embed, which is an iframe plus postMessage. If the user needs call records, analytics or automation, it says to use the Zoom Phone REST API and webhooks.